**Since we uploaded our approved code list, I assume Claude validates that work is billed to the right code and that the codes exist in our finance system?**

Neither check happens. Project and chat tags on Claude Enterprise are self-reported: people choose the project or tag for their own work, and Claude doesn't verify that the work actually belongs there. Setting a tag to "Predefined values only" restricts users to the values on your list, but that is all the list does. The values aren't compared with your finance systems, so a code on the list stays selectable regardless of what those systems say, and a user can pick a listed code that doesn't fit the work.